A proxy placed in front of a self-hosted Claude Managed Agents server has two allowances to make for Files API uploads, which are in preview there. On the upload route, `POST /v1/files`, it must accept request bodies of 500 MB. It must also let a request on that route run for 50 minutes. Both figures exist because uploads can be large and slow.